Instances of `Anthropic::Streaming::InputJsonEvent` each expose `partial_json`, a fragment of tool input (the arguments of a tool call). They are among the events that `stream.each` yields in the Anthropic Ruby SDK on a new Claude API stream created with `tools:`. Other events come through the same loop, so the class is tested before `partial_json` is read.

```ruby
stream.each do |event|
  print(event.partial_json) if event.is_a?(Anthropic::Streaming::InputJsonEvent)
end
```